Boris Cherny, creator of Claude Code at Anthropic, said in the DoorDash Office Hours interview that working with agents is "the most fun I've ever had coding," because he can now prototype and iterate really fast. He also named the other side: with all these agents running, a person is constantly context switching, which is hard and a different way of working. DoorDash co-founder and CTO Andy Fang agreed, calling it "very mentally taxing at times."